Markifact's Spotify Ads MCP is the component behind Spotify Ads by Markifact, a plugin listed in the Claude marketplace. According to that listing, it builds campaigns, ad sets and individual ads on Spotify Ads. Four ad formats are named: audio, video, display and carousel. The listing also says that each change the plugin makes is held for the user's approval.